**Bucket attach refused while Human Review is on**

*Setting up EFS for a customer. My plan was to attach their bucket now and disable Human Review in a second call once that succeeded. The first call is refused. What am I missing?*

That sequence can't work, because Anthropic refuses to attach a bucket or a key to a workspace while Anthropic Human Review is still on. Your first call arrives in exactly that state.

For a platform offering Enterprise Frontier Safeguards (EFS) to its customers, the fix is to combine the two steps. Use the Admin API and send a single request that sets both storage fields, so that the bucket is attached and Human Review is turned off together. Turning off Human Review also needs the Compliance API on and a workspace other than the Default Workspace.